A developer at a bike rental company wants a chat assistant that can check bike availability and book a ride. Her first draft is a long `if/else` chain that scans each customer message for words like "book" or "available" and picks a function, and it misses half the phrasings people use.

Tool use on the Claude API replaces that guesswork with a contract between the application and the model. Her side of the contract is to specify which operations exist, such as an availability check and a booking, and what shape their inputs and outputs take. Claude's side is to determine, from the conversation, when to call an operation and how. She describes the operations as tool schemas, sends them in the request's `tools` array with the user message, and lets Claude choose the call instead of her keyword rules.